**Our team moved a service from `claude-sonnet-4-6` to `claude-opus-5-5` and copied the reasoning settings over unchanged. The same value must mean the same thing on every Claude model, right?**

Don't assume so. On the Claude API, thinking (Claude reasoning through a problem before it answers) is configured with the `thinking` field, and each model decides what it does with each value of that field. Both of your models support thinking, but confirm how `claude-opus-5-5` treats your value before you ship.

Review two more things. Thinking has display defaults, which concern how much of the reasoning you see, and limits apply when thinking is used. For budgeting, note that the bill is identical for every `display` value, and that `max_tokens` is a hard limit on thinking and text together.